In a commercial greenhouse, separate agents handle irrigation, lighting, and harvest planning on self-hosted Claude Managed Agents. All of them read sensors through an MCP server that an authorization server protects. A developer fetches one token by hand and supplies it to every agent, and would like to stop doing so.

Workload authorization grants fit this setup. They arrived in beta for self-hosted Claude Managed Agents on December 9, 2026, as part of agent identity. Your server can get an OAuth access token for each agent, in place of a token that you supply. The irrigation, lighting, and harvest agents would each have their own token and could then call MCP servers that an authorization server protects, including the sensor server.

This self-hosted release followed the December 8, 2026 beta for Claude Managed Agents on the Claude API, which required requesting access.